Sixty-one languages, supported with no additional training: Anthropic gives this number as a headline figure when describing AI customer service built on Claude at one contact center company. The company is ASAPP, maker of GenerativeAgent, and the claim comes from Anthropic's case study titled "ASAPP brings human-level AI to customer service with Claude."